A greenhouse supply shop's chat widget answers from a short planting note or a seed packet PDF, each used for a single question. Hosting the files or uploading them beforehand feels excessive, so the developer wants the content inside the request itself.

Citations on the Claude API allow that through two inline `source` forms on the `document` block. Both pair a `media_type`, naming the format, with `data`, holding the content. In Python:

```python
note_source = {
    "type": "text",
    "media_type": "text/plain",
    "data": "Sow basil indoors in early spring.",
}

pdf_source = {
    "type": "base64",
    "media_type": "application/pdf",
    "data": pdf_base64,
}
```

For the note, `data` is the readable text. For the PDF, `pdf_base64` is the file's bytes encoded as a base64 string. Either dictionary becomes the `source` of a block that also sets `"citations": {"enabled": True}`. The PDF must have extractable text to be cited.